Anyone who wants to understand or change how a Contract Reasoning run behaves has one place to look. The run goes from bootstrap to plan, where it makes its only pause for the user's confirmation, and continues through scope, sweep and triage to the answer in chat. In the Claude for Healthcare plugin, an experimental Anthropic project, that sequence is carried out by the session the user is talking to and is written out entirely in the skill's `SKILL.md`.